Covering all of November 2026 takes a range that starts at midnight UTC on November 1 and ends at midnight UTC on December 1; any other month means editing both dates. With an Analytics API key stored in `ANTHROPIC_API_KEY`, a Claude Enterprise developer can pass that range in Python and split the cost by claude.ai project and by the project tag `cost_code`:

```python
import anthropic

client = anthropic.Anthropic()
rows = client.beta.organization.analytics.cost.list(
    starting_at="2026-11-01T00:00:00Z",
    ending_at="2026-12-01T00:00:00Z",
    group_by=["claude_project_id", "tags.claude_project[cost_code]"],
    limit=1000,
)
```

The call is the beta `cost.list` method for the Usage and Cost Analytics API.